"Will the years line up when the balance sheet pulls from the income statement?" A junior analyst at a lender asks this after noticing that her workbook has many tabs built by different people. The 3-statement-model skill in Anthropic's anthropics/financial-services repository gives Claude four column checks to run before populating a template for the Income Statement, Balance Sheet and Cash Flow Statement.

Claude confirms that line item labels sit in the leftmost column and verifies that historical years come before projection years. It notes the visual border that separates historical periods from projected ones. It also checks that column order is consistent across all tabs, which is the check that answers her question. These steps belong to the skill's layout review, whose purpose is to get data into the correct locations and leave formulas intact.